**Overnight runs with nobody watching the screen**

A museum's web developer leaves Claude working on a ticketing site overnight. During short daytime sessions she clicks through each page herself and reports what looks broken. At night nobody does that, and in the morning the date picker turns out to be unusable.

The longer an autonomous task runs, the more Claude needs to verify correctness without continuous human feedback. Anthropic's guidance for current Claude models is to provide verification tools. For user interface work, helpful choices include:

- the computer use tool
- the browser use tool
- a browser automation MCP server

She adds one of these to her agent's setup and asks Claude to verify each ticketing page with it after making changes. The checking she did by hand during the day becomes a step Claude can perform itself during an unattended run.